**Does the Managed Agents issue-to-PR cookbook run the real `gh` tool against GitHub?**

No. The example data for `CMA_orchestrate_issue_to_pr.py`, found in `managed_agents/example_data/orchestrate` of the anthropics/claude-cookbooks repository, includes a bash script named `gh-mock` that fakes the `gh` subcommands relevant to the workflow. It doesn't forget between calls: the script persists its state in a `.gh-state/` directory. That is also where the outcome of a run is recorded, since the pull request's final status ends up in `.gh-state/pr_101.json`. The directory as a whole is a self-contained mock of a maintainer workflow, built for a Claude Managed Agents agent to take an issue through to a merged PR.